Notifications flood a knowledge manager's team channel. She set up an alert for whenever someone changes how shared documents flow into Claude chats, and most of the alerts turn out to be plain refreshes where nothing was edited.

Her alert reads the Claude Compliance API activity feed, GET `/v1/compliance/activities`, and fires on every `claude_chat_sync_source_updated` activity. That type covers updates to the configuration of a chat sync source, which is a connection that syncs external content into Claude chats. The field that separates real edits from noise is `config_changed`. It says whether the stored configuration changed, including sync settings such as path filters. It is false for a re-sync or a metadata-only refresh of the same resource.

She can drop activities where `config_changed` is false. The boolean is optional and nullable, so her rule also has to decide how to treat a missing or null value.